# Peer review of a draft for the MCP Tasks and Events Working Group

A colleague asked for comments on an illustrative draft before raising it with the Model Context Protocol (MCP) Tasks and Events Working Group (WG). The outline read:

```text
1. Build a general-purpose pub/sub layer for all applications
2. Revise notifications/tools/list_changed (unrelated to server push)
3. Make a breaking change to the events specification
4. Approval path: WG consensus only
```

**Item 1: remove.** General-purpose pub/sub infrastructure beyond what the MCP protocol requires is outside this group's scope. Bringing it in would be a scope expansion, which requires Core Maintainer approval.

**Item 2: remove or justify.** The group does not take on modifications to existing notification primitives, `notifications/tools/list_changed` and `notifications/resources/updated` among them, when they do not relate to proactive server-initiated delivery. The draft itself says that this revision is unrelated.

**Items 3 and 4: correct the approval path.** Consensus in the WG is the first step for a spec change, not the last. An additive change goes on to Core Maintainer approval. A breaking or fundamental change, which item 3 is, needs Core Maintainer approval plus wider review.

**Next step.** Proposal review is one of the two purposes of the group's Working Session, technical discussion being the other. The session runs weekly for 30 minutes, and meetings are published at meet.modelcontextprotocol.io.